Regenerate, Reset and Download PNG are the three buttons at the bottom of the sidebar, in a fixed Actions section, and all of them must function. Above Actions sits an optional, customizable Colors section, above that a customizable Parameters section, and at the top a fixed Seed section whose prev/next/random/jump/display controls must also work. This Seed, Parameters, Colors, Actions ordering is the sidebar that the algorithmic-art skill in Anthropic's anthropics/skills GitHub repository asks Claude to build for generative art.